**Creating and maintaining organization workspaces from Rust**

Two requests target the collection path `/v1/organizations/workspaces`: `POST` makes a workspace, and `GET` lists workspaces as `Page<Workspace>`. Two more target `/v1/organizations/workspaces/{workspace_id}`, where `GET` fetches one workspace and `POST` modifies it. Archiving uses `POST /v1/organizations/workspaces/{workspace_id}/archive`. Making, fetching, modifying and archiving all return a `Workspace`. Rust code reaches these through the Anthropic Rust SDK methods `create`, `list`, `retrieve`, `update` and `archive` on `client.organization().workspaces()`.

```rust
// WorkspaceListParams -> Page<Workspace>
client.organization().workspaces().list(list_params).await
// WorkspaceRetrieveParams -> Workspace
client.organization().workspaces().retrieve(retrieve_params).await
// WorkspaceUpdateParams -> Workspace
client.organization().workspaces().update(update_params).await
// WorkspaceArchiveParams -> Workspace
client.organization().workspaces().archive(archive_params).await
```